Claude Sonnet 4.5 is retired everywhere except Amazon Bedrock (bedrock-runtime). Claude Sonnet 4 has a different exception: it is retired except on Claude Models on Google Cloud (Google managed). Despite their status, both keep a row in the price table of Claude's Message Batches API, where each shows $1.50 / MTok for batch input and $7.50 / MTok for batch output, with MTok meaning one million tokens.